**Organization-wide blocking of interactive connector tools**

An Owner on a Claude Team or Enterprise plan can block an interactive connector's tool for the whole organization. Interactive connectors display a connected service's app inside a Claude conversation, and blocking the tool that opens the app keeps it from appearing. A restriction set by the Owner covers everyone in the organization who uses that connector. Individual users can't override it. The setting is made in **Organization settings > Connectors**.